**Getting a single multiple-choice letter from Claude Opus 4.5**

A one-letter answer to a multiple-choice question takes two settings on Claude Opus 4.5 through the Messages API. Cap output at one token, and end `messages` with assistant text that breaks off just where the letter belongs. That trailing text is a prefill. In Python:

```python
message = anthropic.Anthropic().messages.create(
    model="claude-opus-4-5-20251101",
    max_tokens=1,
    messages=[
        {"role": "user", "content": "What is Latin for ant? (A) Apoidea, (B) Rhopalocera, (C) Formicidae"},
        {"role": "assistant", "content": "The answer is ("},
    ],
)
print(message)
```

The reply's text is `C`. A `stop_reason` of `max_tokens` is expected here, given the one-token cap. Raise the cap whenever the answer runs longer.